# Briefing for attorneys reviewing a dsar-response draft

**What produced the draft.** The `dsar-response` skill is one part of the Privacy Counsel Plugin (`privacy-legal`) in Anthropic's anthropics/claude-for-legal repository on GitHub. Given a Data Subject Access Request (DSAR), or a request for deletion, portability or correction, it takes Claude through identity verification, a system-by-system search for data and an exemption assessment, and ends with drafts of the acknowledgment and the substantive response letters.

**A decision that may come to you mid-task.** Under the skill's "No silent supplement" rule, thin results from the configured legal research tool on a jurisdiction's rights, exemptions or deadlines are supposed to halt the work. Claude is told to report the number of results and the tool, and not to make up the shortfall from web search or model knowledge without asking. The choices offered are a broader query, a different research tool, a web search whose results are tagged `[web search — verify]`, or flagging the point as unverified and stopping. Accepting lower-confidence sources is a lawyer's call.

**Where to spend checking time.** Citations from model knowledge arrive in three tiers. Those marked `[verify-pinpoint]`, such as subsection letters, volume and page numbers or paragraph numbers, have the highest fabrication risk according to the skill and always need comparison with a primary source. The `[verify]` tier covers implementing regulations, agency guidance, case holdings, thresholds, effective dates and post-2023 amendments. The `[settled]` tier holds stable, well-known references like GDPR Art. 33, CCPA § 1798.100 and FTC Act § 5.

**A caution on `[settled]`.** The tag lowers priority and does not remove the check. The skill's list includes the 45-day CCPA response window under § 1798.130(a)(2), as a concept, and that reference should still be verified before filing.